Halfway through a board matter, a small-firm attorney takes a call from a new client and wants to record the engagement without losing her place in the current work. The `matter-workspace` skill in Anthropic's claude-for-legal corporate-legal plugin handles this through `/corporate-legal:matter-workspace new <slug>`. After the intake interview, Claude writes `matters/<slug>/matter.md` from the skill's template, seeds `history.md` with a single "Opened" entry and creates an empty `notes.md`. The skill tells Claude not to switch to the new matter automatically. Claude asks instead:

```
Want to switch to `<slug>` now? (`/corporate-legal:matter-workspace switch <slug>`)
```

Her board matter therefore stays active unless she chooses to switch.